Suppose one Idira Secure Workload Access (SWA) workload already calls the Claude API through Workload Identity Federation, and a second workload arrives that needs different access. The second one gets its own pair of resources: a new Anthropic service account, which is the identity it acts as, and a new rule. This keeps access narrowly scoped, with each service account served by a single federation rule.